**A lesson can come with several handouts. Does Claude need a separate render command for each Word file in the K-12 lesson plan skill?**

It needs only one. The `k12-lesson-plan-creation` skill in anthropics/k12-teacher-skills renders all of its Word documents with a single command, which Claude is to run in the same turn:

```bash
bash scripts/render_all.sh lesson.json "$OUTPUT_DIR"
```

The first argument is `lesson.json`, the file that lists the documents to produce. The second is `$OUTPUT_DIR`, the directory that the script writes into. One run covers every document listed, such as the lesson plan and the student materials.